# Threat Model Note: Altered Events and Unrecognized Entries

This note covers how a verifier for the Access Transparency transparency log (beta, Compliance API) responds when the data it receives has been changed. A leaf is the log's stored record of one event. An inclusion proof ties a leaf hash to the log's Merkle tree.

**Fixed ground.** A written leaf is never modified or re-hashed, and its version is permanent. New fields, event types, or rules arrive under a fresh version byte, so older and newer versions can coexist in one log.

**Case 1: an optional field is edited in the served event.** Someone strips, inserts, or rewrites `user_profile_id`. The verifier rebuilds entries under each version containing every optional field that the event has as a string (all versions if there are none, and no others), and accepts if the proof matches one hash.

- Stripped: candidates under `0x01` and `0x02` both lack the key, while the stored leaf has it.
- Inserted: only `0x02` is rebuilt, with a key that the stored leaf lacks.
- Rewritten: the `0x02` candidate has different bytes.

All three fail, whichever leaf the log holds. The guarantee applies to verifiers that rebuild a leaf version containing the field.

The candidate approach is needed because neither the Activity Feed nor the proof endpoints disclose a leaf's version. Only its bytes in an entry bundle do.

**Case 2: a raw entry is unfamiliar.** Code that parses leaf entries directly, for instance from an entry bundle (the log's consecutive raw entries), rejects an unknown version byte. It also rejects any `type` other than `anthropic_access` or `cmek_preserve`.